Rafael, a QA engineer at a travel booking startup, is building a mock for a test. The code under test looks up a bot's standing in a workspace, and he needs a realistic success payload to stand in for the live call.

The call is the Claude API's Get Service Account Workspace Member endpoint (`GET /v1/organizations/workspaces/{workspace_id}/service_accounts/{service_account_id}`), whose example 200 response has six fields:

```json
{
  "created_by_actor_id": "created_by_actor_id",
  "implicit": true,
  "service_account_id": "service_account_id",
  "type": "service_account_workspace_member",
  "workspace_id": "workspace_id",
  "workspace_role": "workspace_admin"
}
```

His mock should keep `implicit` as a boolean, `true` in this example, and set `type` to `"service_account_workspace_member"`. The `"workspace_admin"` value is the example's role; a real response carries the service account's own role in that workspace. The live call needs an OAuth access token with the `org:admin` scope; Admin API keys are not accepted.